The built-in sandbox tools of Claude Managed Agents (beta) split into two groups for permission policy. `read`, `glob` and `grep` get `always_allow`, since they read sandbox files and change nothing. `bash`, `write` and `edit` get `auto`. Use `always_ask` on any of those three if you cannot undo its changes outside the sandbox, and on `bash` if you relay end-user text. These Python entries go in the `configs` of an `agent_toolset_20260401` toolset:

```python
{"name": "grep", "enabled": True, "permission_policy": {"type": "always_allow"}},
{"name": "edit", "enabled": True, "permission_policy": {"type": "auto"}},
```